**`managed-agents-2026-04-01`, `mcp-tunnels-2026-06-22` and `agent-memory-2026-07-22`**

These three `anthropic-beta` values each belong to a beta API on the Claude API that is scoped to particular endpoints, and the value is required on every request to those endpoints. `managed-agents-2026-04-01` covers the Claude Managed Agents endpoints `/v1/agents`, `/v1/sessions` and `/v1/environments`. `mcp-tunnels-2026-06-22` covers MCP tunnels at `/v1/tunnels`. `agent-memory-2026-07-22` covers `/v1/memory_stores` together with its sub-resources.